`results` is the required field of `Example` that stores outcomes in hillclimb state schema v2, the `state.json` format that the claude-api skill's eval report renderer reads. An `Example` is one row of the eval set. Its `results` object is keyed by variant id, such as `baseline` or `v1`, and each value is a `RepResult[]` with one entry per repetition (rep) of that row. The array for a given variant is allowed to be empty.

```ts
results: { [variant_id]: RepResult[] }
```